`error.name` and `agent.query_phase` are the failure attributes of `agent.query`, the root span that Claude for M365 (the add-in for Excel, PowerPoint, Word, and Outlook) sends to a custom OpenTelemetry collector for each user turn. Both are set on failure. `error.name` holds the exception class name, and `agent.query_phase` holds the phase at failure. Custom collectors are available to Claude Enterprise organizations and to direct-provider deployments on Amazon Bedrock, Google Cloud Vertex AI, Microsoft Foundry, or an LLM gateway.